**Which `claude` binary the proxy uses**

`/var/lib/agent-proxy/.local/bin/claude` is the path later setup commands use when the proxy's account has `/var/lib/agent-proxy` as its home. It is a dedicated Claude Code copy, v2.1.352 at minimum, that serves nothing but the self-hosted Agent Proxy, currently in public beta. The native installer puts it there for the `agent-proxy` user only. After checking that `use_pty` appears in `sudo -l`, Debian and Ubuntu administrators can run the following, which defaults to the `latest` channel:

```bash
sudo -u agent-proxy -H bash -c 'curl -fsSL https://claude.ai/install.sh | bash'
```